**Q: My wrapper greps `prefix_diff.py` output for `MISMATCH` and passes otherwise. Is that sufficient?**

That wrapper misses a whole class of breaks. `prefix_diff.py` compares consecutive captured Claude API requests for preserved thinking, the check on models such as Claude Sonnet 5.5 that keeps earlier reasoning valid only when history is unedited. Its `MATCH`/`MISMATCH` content comparison excludes the thinking blocks themselves. Problems with those blocks appear on the separate `!` chain line, printed as `CHAIN-BREAK`.

A pair can therefore show no content mismatch and still be broken. `CHAIN-BREAK` is a break, not a warning, and it counts in the script's exit status. Have the wrapper use the exit status, and read the chain line together with the verdict.